How much of revenue should operating costs consume in a valuation forecast? One set of typical ranges puts General & Administrative spending at 8-15% of revenue, with leverage appearing as the company grows, Research & Development at 10-30% where the company is a technology business, and Sales & Marketing at 15-40%, with the level set by the business model. These figures guide the operating expense modeling step of dcf-model, the discounted cash flow skill that Anthropic publishes in the model-builder plugin of its financial-services repository.